**Where the `~~calendar` connector is used**

The `~~calendar` connector, a placeholder for the user's connected calendar tool, is an entirely optional part of the Common Room plugin in the anthropics/knowledge-work-plugins GitHub repository. Two skills use it. The call-prep skill automatically pulls attendee names from upcoming meetings. The weekly-prep-brief skill fetches all external meetings scheduled in the next 7 days. When no calendar is connected, both skills fall back to asking the user for meeting details manually.